The automatic recovery test request in Inference hooks, which Anthropic sends in the background to learn whether a Claude Enterprise organization's AI security server works again after a circuit breaker trip, is a prompt. An AI security server built only for the beta file checks therefore has to answer it as well. The breaker resets on its own only when this request gets a valid allow or deny verdict.